The `standup` command of the Slack plugin in anthropics/knowledge-work-plugins ends with a review step. After formatting the standup update it has drafted from the user's recent Slack activity, Claude is told to present it to the user for review. The user then has three options: edit it, adjust it, or ask Claude to post it to a specific Slack channel.